**Preparing developers before the gateway rejects other programs**

Developers can keep working while a Claude apps gateway begins turning away most non-Claude Code clients, provided the preparation follows a fixed sequence. It opens with Claude Code v2.1.340 or later on their machines. Next comes Claude Desktop v18.57950.0 or later, with its configuration served from this gateway. Third, the administrator adds `CLAUDE_CODE_GATEWAY_HINT_HEADERS: "1"` to `env` in every policy that has Claude Code settings and lets an hour pass for open sessions to pick it up. Last is a notice that `claude plugin eval` will no longer work. Only after all four does the administrator set `require_loaded_settings: true`.